**Can I make the work poll wait 30 seconds? It comes back instantly when the queue is empty.**

Not for 30 seconds, no. On the Claude API's beta Poll for Work endpoint (`GET /v1/environments/{environment_id}/work/poll`), which reads the work queue of a self-hosted sandbox environment, the wait is controlled by the optional query parameter `block_ms`. Its value is in milliseconds and has to fall between 1 and 999, so the longest wait for one request is just under a second.

The instant return you see is the default behavior: with `block_ms` left out, the poll doesn't block, and it responds right away if no work is available. Note that the environment worker in the SDKs and CLI makes these calls automatically, so direct polling isn't required.